Characters in an online role-playing game speak lines generated on the fly, and pauses break the mood. The studio reaches Claude Fable 5.2 through Google Cloud and hasn't chosen between the two offerings there. The lead programmer wants to know whether quicker replies depend on that choice.

Fast mode is available on both: Claude Models on Google Cloud (Anthropic managed) and Claude Models on Google Cloud (Google managed) each support it for Claude Fable 5.2. It is turned on the same way as on the Claude API, with `speed: "fast"`, so that setting stays the same whichever offering the studio picks.

Budgeting needs one extra check. On the Google managed offering, Google Cloud sets the prices, so the studio should get its fast mode figures from Google Cloud's pricing before estimating the cost.